A skill runs one search for a machine's bearing history or for a PM plan in a document library, gets nothing back, and announces that no such record exists. The record was there all along. Anthropic's Claude for Manufacturing plugin treats this as a distinct kind of error, a companion to misquoted counts and ratios, and gives it a name in its shared file `computed-figures.md`: the "confident absence."